# Reference card: where web fetch runs and under what terms

Web fetch is the Claude Platform tool that retrieves webpages and PDF documents for Claude.

**Models.** Every model can use it.

**Messages API.** Add a `web_fetch` tool to `tools`.

**Message Batches API.** Batched requests may include the tool. A web fetch call made this way has the same price as one in a regular Messages API request.

**Managed Agents.** Adding the agent toolset is enough, because web fetch belongs to it and starts enabled. The toolset's `web_fetch` entry accepts domain lists, which cannot contain paths, and `max_content_tokens`. Three options are unavailable: `max_uses`, `citations` and `cache_control`.

**Size guard.** `max_content_tokens` works in both the Messages API and Managed Agents. Set it according to use case and budget so that an unexpectedly large document does not consume excessive tokens.

**Zero data retention (ZDR).** The tool is eligible, on `/v1/messages` with the `web_fetch` tool, subject to these qualifications:

- Restrictions apply to Covered Models.
- `web_fetch_20260209` and later versions are not eligible for Legacy ZDR or EFS ZDR by default. The reason is dynamic filtering, where Claude writes and runs code that filters fetched content before it reaches the context window.
- Dynamic filtering is disabled by setting `allowed_callers` on the tool:

```json
{
  "type": "web_fetch_20260318",
  "name": "web_fetch",
  "allowed_callers": ["direct"]
}
```

- Publishers of fetched websites might retain request data, such as the URLs fetched and request metadata, according to their own policies.

**Platform limit.** Microsoft Foundry deployments hosted on Azure support only `web_fetch_20250910`, which has no dynamic filtering.